**Q: A likely acquirer just closed a deal in our target's space. I'd guess that could cut either way. Does Anthropic's buyer-list skill see it like that? Also, any cautions about competitors?**

A: Your guess matches the skill's view. The buyer-list skill in the Investment Banking plugin of anthropics/financial-services advises researching recent M&A activity because buyers who just did a deal in the space "are either hungry for more or tapped out". On competitors, the skill advises checking direct competitors, the companies in the same space as the target, for antitrust concerns and flagging any that might face regulatory issues.